Next quarter a regional coordinator must bring staff in remote district offices onto an AI assistant. Connections are poor and nobody can spare a full day for a workshop. What should she arrange first?

Prosper Global learned four lessons about bringing field teams onto Claude in new contexts, which Nayid Orozco, its AI Solutions and Delivery Manager, shared in Anthropic's "Claude for Nonprofits" Q&A. First, field teams need persistent context, so that they are not rebuilding background every session. Second, they need version-aware accuracy on technical systems. Third, remote districts need a low-bandwidth option. Fourth, staff need short practical training rather than long sessions.

The coordinator can check her rollout plan against each of the four. Orozco said the result at Prosper Global is more direct program action, more data-driven decision making, and a more organic approach to adaptive management.